`imagePullSecrets`, `gateway.image` and `tunnel.client.image` are the Helm chart values that point the Claude Enterprise MCP tunnel stack at a private registry. List your pull Secret under `imagePullSecrets`. Under each of the two image keys, set only `repository`, so that the digests in the chart apply. One exception exists: images that you built for a forward proxy need `digest` set as well as `repository`.